Users of Claude Desktop on third-party (3P) who must sign in again at every token expiry may be missing the `offline_access` scope. In ID-token mode, the default for `bearerTokenType`, the app leaves `offline_access` out of a custom scope list unless the administrator writes it in. With no custom list, the browser sign-in asks for `openid profile email offline_access`. The list is the space-separated `scopes` string in the `inferenceIdpOidc` object, available since version 2.7032.0.